**Resolving a science standard in `k12-lesson-differentiation`**

`k12-lesson-differentiation` (anthropics/k12-teacher-skills) begins its science sequence by resolving the standard through the Learning Commons Knowledge Graph tool `find_standard_statement`. The subject is always passed, and the U.S. state is added when known:

```
find_standard_statement(code=<code>, academicSubject="Science", jurisdiction="<state>")
```

Claude retrieves the verbatim text of the Performance Expectation (PE) and its `caseIdentifierUUID`. Texas uses TEKS Science, so `jurisdiction="Texas"` is passed if the teacher's state is Texas. When the graph returns a state-specific standard, its code and text are used verbatim.